**Where does the resumption token come into play for paused results in Claude's Message Batches API?**

It applies when the batch request enables Resumable Messages, which are in beta. For such a request, a result with `stop_reason: "pause_turn"`, meaning that the turn did not complete, is continued in a later batch. The follow-up request in that batch carries two things: the resumption token from the paused result and the paused content itself.

Act promptly, because the resumption token can expire soon after the batch ends. Also note that with Resumable Messages a result of type `succeeded` can be a paused turn, so check for a pause even on successful results.